`resultType`, the Model Context Protocol (MCP) field that tells a client how to parse a result, is mandatory for servers implementing version 2026-07-28 but is not included by servers on earlier protocol versions. A backward-compatibility rule covers the gap. When a 2026-07-28 client gets a result from such an older server, the client MUST treat the missing `resultType` as having the value `"complete"`.